**Subnet-based PAC rules give the shell a different proxy**

A proxy auto-configuration (PAC) script that picks a proxy according to the client's subnet may return one answer for the device and another for commands in the sandboxed shell of Claude Desktop on 3P. Within the sandbox, the script sees the sandbox's internal address in place of the device's address, whether it is the script from the OS settings or a pinned one. The function that reports this internal address is `myIpAddress()`.